The `phone_peering` scopes are three Zoom classic OAuth scopes that concern E164 phone numbers sent via the peering API. As listed in the classic OAuth scopes reference of the Zoom plugin (anthropics/knowledge-work-plugins), `phone_peering:master` is for viewing and managing subaccounts' numbers, `phone_peering:read:admin` is for viewing the numbers, and `phone_peering:write:admin` is for viewing and managing them.